`system` at the top level and `role: "system"` inside `messages` can appear together in a single Claude Messages API request, on supported models such as Claude Opus 5.6. The first covers the entire conversation. The second takes effect at its own position, and it prevails for later turns if the two disagree. In this Python SDK call, the second entry overrides the brevity rule:

```python
client = anthropic.Anthropic()

response = client.messages.create(
    model="claude-opus-5-6",
    max_tokens=1024,
    system="You are a code review assistant. Be concise.",
    messages=[
        {"role": "user", "content": "Review process() in utils.py for performance issues."},
        {"role": "system", "content": "From now on, explain each suggestion in full detail."},
    ],
)
```